A procurement manager at a furniture company has three supplier agreements and needs to know how their payment terms differ before a meeting. She also wants the exact wording behind each answer, since her director will ask where it came from. Her company keeps its contracts in Ivo.

The Ivo plugin, listed in the Claude marketplace, fits this job. It connects Claude to Ivo so that she can explore her contracts, ask contract questions, compare terms, and retrieve data that has been extracted from them. The extracted data comes with supporting quotes, which serve as evidence for the answer. After adding the plugin to Claude and connecting it, she can ask Claude to compare the payment terms of the three agreements and return the quotes that support them. The plugin requires a paid Ivo account with Intelligence access and permission to the relevant contract rooms.